**Q: I assumed the spend limit endpoints in the Claude Enterprise Admin API would give me a cost breakdown per user over time. I can't find one. What am I missing?**

That report lives in a different API. Per-user and time-bucketed usage and cost reporting for a Claude Enterprise organization comes from the Analytics API. The spend limit endpoints of the Claude Enterprise Admin API have another job: they show each member's limit on usage credit spending and their spend so far in the current period, let you set a per-user limit, and let you handle requests for a higher one.

If you want to track spend by cost code, the Admin API can also set project tags, a beta feature. The Claude Enterprise Admin API itself is in public beta, for Enterprise organizations with usage credits enabled.